A team building an invoice-parsing service on AWS Lambda wants its function to call Claude using the IAM role it already runs as. Their first attempt fetched an identity token once at cold start and then had no way to renew it.

Workload Identity Federation on the Claude API fits this case. It lets a workload authenticate by exchanging an AWS-signed OIDC identity token. On the STS path, which is the recommended one for Lambda, EC2, ECS and EKS, the function calls AWS STS `GetWebIdentityToken` with `https://api.anthropic.com` as the audience. The result goes to the Anthropic SDK's federation credentials, through `identity_token_provider` in Python.

Where that SDK option takes a token provider, the SDK calls STS again on each refresh. The Lambda team therefore supplies a function that fetches a token, and the SDK invokes it whenever it refreshes.